Thinking-block stripping applies to Claude Opus models before 4.5, Sonnet models before 4.6, and Haiku models through Haiku 4.5. On these models, a Claude API request with thinking enabled and a regular (non-tool-result) user message removes previously cached thinking blocks from context. Every message after the first stripped block then falls out of the prompt cache. Agent loops show it as a jump in `cache_creation_input_tokens` on turns where a plain user message comes after tool use.